While wiring Claude Code into a nightly build, a release engineer named Amara copied two variables from her laptop into the CI job and skipped the third. The job stopped with `No project was given`.

Her organization uses Claude Models on Google Cloud (Anthropic managed), which is the Claude API run by Anthropic and reached through a Google Cloud project, so Claude Code has to know which project to use. The fix for this error is to set `ANTHROPIC_GOOGLE_CLOUD_PROJECT` to the Google Cloud project ID and then restart Claude Code. For a CI job, Amara sets the variable in the job's environment. On a workstation it goes in the `env` block of `~/.claude/settings.json`:

```json
{
  "env": {
    "ANTHROPIC_GOOGLE_CLOUD_PROJECT": "my-project-id"
  }
}
```

Her own project ID replaces `my-project-id`. In an interactive session, the `GCP project` line in `/status` shows which project Claude Code is using.